If debug messages from the Anthropic TypeScript SDK (`@anthropic-ai/sdk`) never reach your pino output, check two filters. One belongs to the logger: pino starts at level `"info"` unless told otherwise, and debug messages are hidden at that level. The other belongs to the SDK, which forwards to a custom logger only the messages allowed by its `logLevel` client option. Open both as follows:

```typescript
import pino from "pino";

const logger = pino({ level: "debug" }); // pino's own filter

const client = new Anthropic({
  logger: logger.child({ name: "Anthropic" }),
  logLevel: "debug" // the SDK's filter
});
```